An overall financial health score, immediate and medium-term recommendations, and a list of risks paired with mitigation strategies make up the later parts of one sample agent report written in Markdown. Earlier parts hold an executive summary, current figures for cash, runway and revenue, a month-by-month cash flow forecast table, key financial ratios, the effect of strategic initiatives and a fundraising timeline. All of it uses sample data for a made-up company, TechStart Inc. This document is the Q2 2024 Financial Forecast Report from the Chief of Staff agent example in Anthropic's claude-cookbooks GitHub repository.